**"Check the vendor's site for the latest specs"**

A job clause like this asks a Claude Managed Agents agent to go online, and it touches two configs. In the environment, if networking is `limited`, the vendor's site has to be listed in `allowed_hosts`; with no hosts listed, the web tools return no page or search result. In the agent config, the tool that does the lookup must be on:

```yaml
configs: [{name: web_fetch, enabled: true}, {name: web_search, enabled: true}]
```

`web_search` locates pages and `web_fetch` reads a given URL.